An engineer at a freight company prototyped invoice extraction with Claude on Amazon Bedrock, using one catch-all tool and listing the fields in the prompt. The system is about to feed live billing, and each invoice holds shipments that contain line items and charges. She wonders whether the shortcut can stay.

A dedicated JSON schema is the right choice now. Her shortcut is the flexible `to_json` approach, in which a generic tool accepts any object, and its results are not quite as good as those of a schema written for one task. Dedicated schemas should be used for critical production data extraction, for complex nested data structures, and when the highest possible accuracy is needed. Her billing job meets all three conditions, so she should write a detailed schema for invoices and keep `to_json` for experiments.